**Q: A colleague said Claude for Nonprofits is basically a coupon for regular Claude. Is that all it is?**

No. Anthropic describes Claude for Nonprofits as "more than discounted access to Claude." By Anthropic's account, it is the same frontier AI that the world's largest organizations run, set up for the way nonprofits work and built together with nonprofits. Nonprofit pricing is one of the things it brings together. The others are skills and plugins for work such as fundraising, marketing and hiring, free training, and a network of partners. Anthropic says the purpose of combining these is to give a nonprofit's team a clear path from its first login to real impact on its mission.